**Handover note: the invoice-matching service on Claude Sonnet 4.5**

Marta, you inherit this service on Monday. It calls Claude Sonnet 4.5 with thinking and a set of ledger tools. Four things are worth knowing before you change it.

**The model's availability is limited.** Anthropic has retired Claude Sonnet 4.5 on the platforms that it operates. We call the model through a partner-operated platform, and partners choose their own retirement schedules. Put our partner's date in your calendar.

**The model has an ability that most replacements lack.** Context awareness lets a model follow its remaining context window throughout a conversation and fit a long job to the space actually left, with no guessing about token counts. Claude Sonnet 4.5 shares it with Claude Haiku 4.5 and nothing else, so retest long batches after any model change.

**Output cost is more than the visible text.** On the turn where Claude requests a tool and on the turn where we return the result, each output component is billed as output tokens. That covers thinking, text and the tool use request. On both turns, every input and output component also takes room in the context window.

**History grows even though old thinking leaves.** Claude Sonnet 4.5 strips previous thinking blocks, but everything else from a finished tool cycle moves on to the next `user` turn: the tools configuration, prior user messages, text responses, tool use blocks and tool results. All of it still counts toward the 200k-token window, and so does the thinking block that Claude writes in the current `assistant` turn. A large ledger export returned early in a batch is therefore still using space at the end.